One streaming service has two support queues: billing disputes, now on Claude Opus 5, and login help, recently moved from Claude Sonnet 4.6 to Claude Sonnet 5. An engineer drafts a proposal promising that tidying the old instructions will make both queues cheaper and more accurate.

Anthropic's support-desk evaluation of a prompt audit (removing patterns written for older models), run on 44 tickets in early August 2026, backs only part of that promise. The audit took 14% off the cost per ticket in both migrations. Accuracy rose only on Claude Opus 5, from 92% to 97% on prompts written for Claude Opus 4.8, with a 95% confidence interval of 3 to 8 points. On the Sonnet migration, accuracy differences were within noise.

The proposal should cite lower cost for both queues, list better accuracy for billing alone, and confirm both on the service's own tickets.